**Why the Claude Code engine on an SSH host doesn't update in the background**

On the host of an SSH remote session, the Claude Code engine doesn't run background updates when the session comes from Claude Desktop on third-party (3P) installed with the offline installer. Its version follows the Claude Desktop version instead. The mechanism is a value that Claude Desktop supplies when it launches the engine: `DISABLE_AUTOUPDATER` is set to `1`, which switches those updates off.